A florist who uses Xero paid her flower wholesaler on Monday and fears that a second copy of the same bill is still waiting for payment. She wants to know what a check would look for. For a Xero ledger, the month-end-prep skill in Anthropic's small-business plugin tells Claude to search bills and invoices rather than bank lines. A pair qualifies when it has the same contact and the same total, falls within 5 days, and is either both unpaid or has one already paid inside that window.

Her worry matches the second condition, which the skill calls the costly one: the "paid-once-about-to-be-paid-twice case." Bank lines are the wrong place to look because a bill entered twice in Xero sits as two unpaid documents and produces no bank line until one is paid.